A dog-walking service's founder wants one runnable Python file that lets Claude answer "Is it nice enough out for the long route?" by calling her own function. She has fragments from several places but no whole program.

The beta tool runner in Anthropic's Python SDK needs five pieces: import `Anthropic` and `beta_tool`, create the client, decorate each tool function, build the runner, and iterate over it. The runner executes the tool when Claude calls it and manages the conversation.

```python
import json
from anthropic import Anthropic, beta_tool

client = Anthropic()

@beta_tool
def get_weather(location: str) -> str:
    """Get the current weather in a given location.

    Args:
        location: The city and state, e.g. San Francisco, CA
    """
    return json.dumps({"temperature": "20°C", "condition": "Sunny"})

runner = client.beta.messages.tool_runner(
    model="claude-opus-5-6",
    max_tokens=1024,
    tools=[get_weather],
    messages=[{"role": "user", "content": "Is Portland, OR nice enough for the long route?"}],
)
for message in runner:
    print(message)
```